**How Claude is told to get data through the sanity gate in portfolio-rebalance-review**

These steps come from the portfolio-rebalance-review skill in the Claude for Financial Advisors plugin. They cover reading a system and vetting its data before Step 2, the drift analysis that compares current allocation with a target.

1. Check for provider instructions. Ahead of the first call to any system that Claude reads itself, list `${CLAUDE_PLUGIN_ROOT}/providers/`. If a folder is named for that system, read every file in it and follow it for the whole read.

2. Dispatch the data-sanity gate to its subagent in the foreground, so that the result arrives inside the same turn:

```
Agent(claude-for-financial-advisors:holdings-sanity)
run_in_background: false
```

3. Hand over the holdings data, the reported portfolio or household value, and the sleeve (asset-class bucket) structure from the investment policy statement or model, if one is on file.

4. Fall back when needed. If the dispatch errors, is refused because the concurrent-subagent limit is reached, or has not returned by the time the turn would end, run the seven checks by hand: Temporal, Magnitude, Aggregation, Reconciliation, Completeness, Staleness and Duplication. Never end the turn or begin Step 2 with the gate outstanding.

5. Read the result. It is a flag table whose `Contaminates` column names the downstream figure each problem feeds, along with a list of the checks that passed. The subagent does not repair data, drop a position or estimate a missing field.

6. Act on the verdict. `BLOCKING` means a flag would corrupt the drift table itself, so it is resolved with the advisor first. `FLAGS` lets the review go on with the caveats carried into the output.

7. Disclose anything that tripped, and state which conclusions (drift %, performance %) rest on the suspect figure. A bad mark must never flow silently into the drift table.